Responsible AI "isn't just a technology opportunity—it's a trust imperative," according to one of the firms quoted on Anthropic's life sciences page. The same firm says it aims to reimagine the operation of three kinds of teams: clinical, regulatory and commercial. Its approach is to combine its own sector insight with Claude's agentic intelligence. The firm making these statements is PwC.